A credential with replace access to a Claude organization's IP allowlist (Admin API, beta) can push the list in either direction. Its holder can widen the list to admit every IPv4 address, or block every covered system except their own, which includes production API traffic in a Claude Console organization. While the allowlist is off, a stolen credential can change the list from any address, and that list applies when someone turns the allowlist on. Review the list before turning it on.